**Sent `user.interrupt`, got no error, but the outcome never showed `interrupted`. Bug?**

Check whether the session was paused at its session budget (`budget_reached`) when you sent it. In Claude Managed Agents (beta), a `user.interrupt` that arrives in that state is accepted and ignored, and the current outcome, the rubric-graded task in progress, stays active. That would explain both the missing error and the missing result.

Outside the budget pause, an interrupt marks the active outcome `result: "interrupted"` and leaves the session `idle`. So at the budget pause, don't read acceptance as proof that the outcome ended, and don't try to chain the next task: a `user.define_outcome` sent at `budget_reached` returns a 400.